**Disabling web fetch for an organization does not end sessions**

When web fetch or web search has been switched off by an administrator, a Claude Managed Agents (beta) agent that calls it receives an error result and the session keeps running. Narrower control is available too: organization domain restrictions act as a second filter, and a URL or result must clear that filter in addition to the lists on the tool. Both controls live in the Claude Console at platform.claude.com/settings/capabilities, the **Capabilities** page.